Five confirmations come first when a Zoom Meeting SDK Web Component View app gets a preflight check: which integration surface is in use, whether the required credentials are present, whether the lifecycle runs in order, how events and state are handled, and what the cleanup and upgrade posture is. Quick probes, a fast decision tree and source checkpoints follow, in that order. This sequence is the outline of the "Meeting SDK Web Component View 5-Minute Preflight Runbook" in the Zoom plugin from Anthropic's knowledge-work-plugins repository.